**Working out how long to leave Claude's pause unanswered**

An application on the Claude Messages API declared this entry for async tools:

```json
{ "type": "wait_20261101", "name": "wait", "max_wait_seconds": 600 }
```

Claude then asks to wait with an input of 45 seconds. The application may leave the call unanswered for up to 45 seconds, the lower of the two values. Had Claude asked for 900, the cap would be 600. Claude's number is the optional `timeout_seconds` input, which covers a single wait and which the API doesn't act on. With both values absent there is no cap, and the developer should think about setting one.